**Why a reminder outlasts a server-side loop but not a client-side one**

A one-turn reminder on the Claude API stays visible through a server-side tool loop and through the continuation of a turn paused with `pause_turn`, since neither puts a new `user` message in the array. In a client-side loop, the application returns tool results as a user message, and the reminder stops rendering at that point, so a new copy must follow every `tool_result` message. Both behaviors come from turn-scoped system messages (`clear_at: "next_user_message"`, beta header `mid-conversation-system-clear-at-2026-08-21`), which only a later user message can clear.